A Claude Managed Agents session, created from an agent ID and an environment ID, holds state. Its transcript is kept until you delete it. This persistence accompanies the data handling status of the beta feature: Managed Agents is not eligible for zero data retention (ZDR), apart from self-hosted Managed Agents under Legacy ZDR. The session endpoint to which this status applies is `/v1/sessions`.